A white background free of boxes, fills and shading, with quadrants equally sized and aligned, is the look required for the opening slide of an investment banking company profile. Each bullet leads with a key term in bold, as in "**Market Position:** Leading global manufacturer...", and quadrant titles avoid ALL CAPS in favor of Title Case. Arial is the default typeface, replaced when the user or brand guidelines name a different one. These rules belong to fsi-strip-profile, Anthropic's skill in the investment-banking plugin of the anthropics/financial-services GitHub repository.